An audiobook publisher's narration server reports "42% complete" as it works. The developer hopes the agent can relay such figures to editors, and she starts looking for special event types to handle.

There are none to add. In Claude Managed Agents with async tools (beta, header `managed-agents-2026-04-01`), a long call that the MCP server runs as an MCP Task has the same events as any other MCP tool call. Existing handlers keep working, and the `agent.mcp_tool_result` event comes when the call ends.

The percentage won't reach the agent, though. It can't see the progress of a running MCP Task, even when the MCP server reports it. Asking the agent how far narration has come won't yield that figure, so a progress bar for editors needs to get its numbers some other way.